Advanced features can regress after an SDK update, and one iOS design in the Zoom plugin's Meeting SDK skill keeps a fallback path for that case. The same design takes default UI parity as its starting baseline and layers custom UI modules onto selected controls and views. In the partner-built plugin's scenario list, published in Anthropic's knowledge-work-plugins GitHub repository, it is named the branded custom in-meeting experience.